The parent of a code channel, in Claude Tag, is the Slack channel that the code channel was started from. It acts as an inheritance level between the code channel and the workspace only while it's a public channel in the same workspace. Even then, it passes down just two of the six settings in the Claude Tag API (beta, Claude Enterprise organizations only): `instructions` and `environment_id`, the environment where sessions run.